A platform engineer wrote a script that logs shell commands before Claude runs them, and he finds no entry for the push that opened a teammate's pull request. His script is a `PreToolUse` tool hook in Claude Code, and the teammate used `/ship`.

Tool hooks such as `PreToolUse`, along with auto mode's check, don't run for `/ship`'s own commit and push. In VS Code and the Desktop app, `/ship` can skip the commit and push if the organization or the repository has a `PreToolUse` or `PermissionRequest` hook on shell commands.

A similar gap exists during a watch, Claude's ongoing work on the pull request after `/ship`'s review or `/steward`. The hooks and auto mode's check don't apply to the `gh`, `glab`, and `git` commands that Claude Code runs itself outside the sandbox, for example to read the pull request.